**Q: Invited the wrong address to our org. How do I take it back via the Claude API?**

A: Call Delete Invite, one of the four operations in the Claude API's organization Invites resource. It is a DELETE request with the invite's ID in the path:

```
DELETE /v1/organizations/invites/{invite_id}
```

Delete Invite deletes a pending invite to the organization, so it fits your case as long as the invite is still pending. The invite is identified by `{invite_id}`, not by the email address you typed. The path is the same one that Get Invite uses; a GET request there retrieves the invite, while a DELETE request removes it.